**Specialization in multi-agent systems**

Specialization means giving separate agents narrow responsibilities, with tools, instructions or knowledge matched to each. Anthropic's article "Building multi-agent systems: When and how to use them," dated January 23, 2026, treats it as one of the cases where multiple agents are justified, arguing that focused toolsets can improve reliability compared with one agent that holds dozens of tools. The article distinguishes three kinds.

*Tool set specialization.* Performance suffers when an agent has too many tools, and three signals point to splitting them. The first is quantity: an agent with too many tools, often 20+, struggles to pick the appropriate one. The second is domain confusion, which arises when tools span unrelated areas such as database operations, API calls and file system operations, and the agent mixes up which area a task belongs to. The third is degraded performance, where adding tools makes existing tasks worse, a sign that the agent has reached its capacity for tool management.

*System prompt specialization.* Some tasks call for personas, constraints or instructions that conflict when combined. Customer support needs empathy and patience, while code review needs precision and a critical eye. Compliance checking depends on rigid rule-following, while brainstorming depends on creative flexibility. Anthropic says that when one agent must switch between such conflicting modes, separate agents with tailored system prompts give more consistent results.

*Domain expertise specialization.* Certain tasks benefit from deep background that would overwhelm a generalist agent. A legal analysis agent might need extensive context on case law and regulatory frameworks, and a medical research agent might need knowledge of clinical trial methodology. Each specialist carries the expertise for its own responsibilities, so no single agent has to load all of it.